**We have our own protocol template. Will the clinical-trial-protocol skill ignore it in favor of whatever sits in its assets folder?**

No, the order is the reverse. In Step 2 (Clinical Protocol Foundation) of the clinical-trial-protocol skill in anthropics/healthcare, a template that the user provided in Step 0 has first priority, and `assets/` comes second. Claude is told to read `waypoints/intervention_metadata.json` and check the `user_provided_template` field. If `user_provided_template.provided` is `true`, it verifies that the file at `user_provided_template.file_path` exists and is readable. When the file is valid, Claude uses it as the template and stores these values in the metadata:

```
"protocol_template": "[user_provided_template.file_path]"
"template_source": "user_provided"
```

It then displays "✓ Using custom template: [file_name]" and skips ahead to reading the template and shared guidance.